A newsroom's research tooling has drifted in two directions. An editor changed one agent in the Claude Console, and a developer deleted the file for another agent that is still in place. Both are managed by `ant apply`, the `ant` CLI command (version 1.30.0 or later) that syncs files to Claude API resources and tracks them in the lockfile `claude-lock.json`.

Each problem has its own flag. The Console edit makes the command exit with `refusing to apply`. `--force` applies even where a resource was changed, archived, or deleted outside the files, overwriting the edit or creating a replacement:

```bash
ant apply --force
```

The deleted file only produces a warning. `--prune` removes resources that are in the lockfile but no longer declared in a file, archiving them, or deleting them in the case of skills:

```bash
ant apply --prune
```